**The later-change-wins rule for Claude Tag settings**

"The later change wins" is how Claude Tag, Claude's teammate role in Slack, settles repeated edits to one setting. A change can arrive from the Claude Tag API (beta, Claude Enterprise only), from claude.ai, or from Slack. Timing alone decides the outcome: whichever change was made last is the one that applies. None of the three routes outranks the other two, so an API write carries no extra weight over an edit made by hand.